The file `test-fixtures/corpus/threads/INC-2042.md` in Anthropic's oncall-kit GitHub repository (anthropics/oncall-kit) is a test fixture whose heading reads "INC-2042 — 2026-07-05 (FICTIONAL — test fixture)". It is a short, invented incident-channel thread. It opens with alerts-bot reporting `deploy-lag` firing at 10:10 on 2026-07-05. A responder named Kai Chen takes it, checks error rate by release tag, diffs the release against the previous one and checks canary results in the pipeline. Kai names the root cause as "deploy lag: migration contention", posts "fix: reordered." and resolves at +27m. No real incident is recorded in it.